Async tools combined with a message thread follow the thread's retention. On the Claude Messages API, async tools let an application leave a slow tool call running and send the final result later. A message thread isn't eligible for zero data retention (ZDR), and its own retention applies to the whole conversation, including calls that are still running. Away from a thread, async tools add no storage of their own and are ZDR eligible, with restrictions that apply to Covered Models.